**Resolved scope: four values and a hard stop**

The resolved-scope gate is a check in eval hill-climbing, the loop of changing a Claude-powered app and re-running a fixed eval. Ahead of the full pass, the eval runner prints case count × reps × model × estimated cost, using the values it actually resolved. Those values are compared with the plan that the user approved. The case count gets strict treatment: a dry run that resolves a different number of cases than the plan halts the pass, and a warning alone is not enough.